Every Monday, Tomás, who coordinates volunteers for a food bank, repeats the same string of online chores by hand. He can explain the routine in three sentences, but he cannot program it, host it, or make it run on a timetable.

CodeWords, a plugin in the Claude marketplace, is aimed at that gap. According to its listing, CodeWords lets users build, deploy, and run automation workflows and websites directly from conversation. The division of labor is stated plainly. The user describes what to automate or build, and CodeWords "handles the rest," which the listing spells out as four jobs: writing the code, connecting the user's services, deploying to the cloud, and scheduling runs. For Tomás, his part is the description of the Monday routine. The programming, hosting, and timetable that he lacks correspond to the code writing, cloud deployment, and scheduled runs that the listing assigns to CodeWords.